**Detecting a down orchestrator**

An orchestrator outage in a Claude Code self-hosted environment stops every on-demand runner from starting, so cloud sessions wait. Prometheus can spot the outage by noticing that the orchestrator's `connected` series is missing:

```text
absent(claude_code_self_hosted_orchestrator_connected{namespace="claude-runners"})
```

Held with `for: 5m` at severity `critical`, this is the alert `ClaudeOrchestratorAbsent`, meant only for setups with on-demand runners; `claude-runners` stands for your orchestrator's namespace. When it fires after 5 minutes without a scraped orchestrator, inspect the orchestrator workload before anything else, then move to its scrape target if it turns out to be running. Self-hosted environments are a public beta on Team and Enterprise plans.